False positives, meaning GitHub issues that are likely not actually duplicates of the original, are removed before Claude posts anything in the duplicate-finding workflow of the anthropics/claude-code repository. Claude passes the earlier results to another agent, whose task is to filter those issues out. An empty list after filtering ends the process, because Claude is instructed not to continue. This is the fourth step of the dedupe command, found in `.claude/commands/dedupe.md`.